**Enterprise Frontier Safeguards on Claude Platform on AWS: who stores the data, and does Anthropic hang on to prompts?**

You store it. With Enterprise Frontier Safeguards (EFS, in beta) on Claude Platform on AWS, you bring your own storage, and the data sits under your access policies and your audit logging. You supply storage for three categories: Sealed Safety Data (prompts, responses, and model reasoning encrypted in Anthropic's format), Transcripts (readable prompt and response copies), and Safety Correspondence (Safety Cases, Safety Notices, and your Safety Case Responses). Anthropic deletes prompts and responses promptly after the relevant response has been generated and they are written to your bucket.